**An export that stops at recent changes**

A data engineer at a furniture retailer exports the change history of an agent's stored notes, but the file holds only the latest entries and the older ones are missing. His script reads one response and quits.

On Amazon Bedrock, the beta List Memory Versions endpoint for Managed Agents memory stores returns results in pages. The `data` array holds that page's memory versions (records of individual changes to a memory), newest first, which explains why he saw only recent ones. The response also carries `next_page`, an opaque cursor that starts with `page_`. He passes that value unchanged in the `page` query parameter to fetch the next page, and repeats until `next_page` is `null`, which means there are no more results.

```
GET /anthropic/v1/memory_stores/{memory_store_id}/memory_versions?page={next_page}
```